**Failure handling** in Inference hooks (Claude Enterprise) sets what occurs while your AI security server is unreachable or its verdicts time out. It does not guard against a server that has no rules for file frames, the messages sent by the beta file checks. The protocol tells a server to allow a frame type it doesn't recognize, so such a server normally answers `allow`, and every file goes through whatever failure setting you chose. Update the server before you turn on **Check files**.